A training coordinator is planning workshops on Claude for Government. He wants two things: a list of the colleagues who use Claude most, so he can invite them to present, and a sample of the prompts they write, to use as teaching material.

The Claude for Government Analytics API, which is in beta, answers the first request only. Adding `group_by[]=actor` to a request splits the figures by member, and each row carries that member's name and email address along with their token usage or estimated cost. That gives him his invitation list.

The second request is outside what the API returns. It doesn't return conversation content, files, or anything users type into Claude. For sample prompts, the coordinator will have to ask those colleagues directly.